**Q: A teammate described Claude's Compliance API as something that reads chats and files. We have a Claude Console organization as well as a Claude Enterprise one. Does that description fit both?**

It fits the Claude Enterprise side. The Compliance API reads activity records, and in Claude Enterprise it can also read chats and files. For a Claude Console organization, activity records are what it offers, and timing matters: a Console Admin API key can read them if the key was created after the Compliance API was turned on.

When both organizations are linked under a parent organization, which a company with Claude Enterprise normally has, the Compliance API is turned on once for the parent and applies to every linked organization.